**Q: If a Claude response asks for several tools at once, I figured my Rust MCP client should just run the first one. Also, which fields do I pull out of each request?**

Run all of them. The Rust client in the Model Context Protocol (MCP) tutorial, version 2026-07-28, executes every tool call in a response and collects the results, since each `tool_use` block needs a matching `tool_result`.

From each `tool_use` block (Claude's request to run a tool), the client reads three fields: `name`, `id` and `input`. A missing `name` or `id` is an error, while a missing `input` defaults to `{}`.

```rust
for tool_use in &tool_uses {
    let name = tool_use.get("name").and_then(Value::as_str)
        .context("tool_use block has no name")?;
    let id = tool_use.get("id").and_then(Value::as_str)
        .context("tool_use block has no id")?;
    let input = tool_use.get("input").cloned().unwrap_or(json!({}));
    // call the tool and collect its result
}
```

The `id` later becomes the result's `tool_use_id`.